Tool search with `defer_loading` is a Claude API cost lever for applications that send many tool schemas or heavy ones. It defers those schemas behind a search step, which pays off when they run to tens of thousands of tokens. Under roughly 10K schema tokens the search step is only overhead, so small tool sets are better left as they are.